**Need a Python snippet: attach an already uploaded file to an existing Claude Managed Agents session, then confirm it's there.**

Use the session resources API, part of the Claude Managed Agents beta. Here `session` is the existing session and `file` is the object that your Files API upload returned:

```python
resource = client.beta.sessions.resources.add(
    session.id,
    type="file",
    file_id=file.id,
)
print(resource.id)  # "sesrsc_01ABC..."

listed = client.beta.sessions.resources.list(session.id)
for entry in listed.data:
    print(entry.id, entry.type)
```

The `add` call takes the session ID positionally, followed by `type="file"` and the `file_id`. The `list` call maps to `GET /v1/sessions/{session_id}/resources` and returns its entries in `.data`, each with an `id` and a `type`. To confirm the attachment, look for `resource.id` among the printed IDs.